**Are all of Claude Code's slash commands hard-coded into the CLI? And how would I add one of my own?**

Most are built-in commands whose behavior is coded into the CLI, but two other kinds ship with Claude Code. A bundled skill is a prompt handed to Claude, and it works the same way as a skill you write yourself. A bundled dynamic workflow fans work out across many subagents and runs in the background. The Claude Code command reference marks these entries as Skill or Workflow, and `/artifact-diagramming` is one example of a bundled skill. To get a command of your own, write a skill, since skills are how users add commands to Claude Code.